Application code uses one kind of key to call Claude, and an administrator may want a script to look after those keys across the organization. In a Claude Console organization they are called Developer API keys, and each works in a single workspace or in several. The script first needs an Admin API key or token as its credential. It then calls the Admin API, whose Console scope includes Developer API keys along with members and workspaces.